A wind-farm monitoring company has an agent that reorganizes sensor exports. Its developer finds a fixed rule for the shell too blunt: always running commands feels reckless, and always asking buries the operators in prompts for harmless directory listings.

Claude Managed Agents offers a permission policy that is decided per call. A permission policy controls whether a tool's calls run automatically, wait for approval or are evaluated by the server, and `auto` is the third kind:

```json
"permission_policy": { "type": "auto" }
```

The server weighs each call's input together with the session's content up to that point, so two `bash` calls can end differently. Every call gets exactly one outcome. It runs when judged safe, it is denied when judged high-risk, or it pauses for a `user.tool_confirmation` event when the server reaches no determination. A call judged safe runs before any operator sees it.